**Five mistaken beliefs about Managed Agents commands in the `ant` CLI**

These corrections concern the `beta:` commands that Anthropic's `ant` CLI provides for Claude Managed Agents.

**"Agents can only be created through `ant apply`."** File-based syncing with `ant apply` is one route. For one-off provisioning, `ant beta:agents create <<'YAML'` takes the definition as YAML on stdin, and `ant beta:agents update --agent-id ... --version N` changes it later. The cost is that tracking the IDs becomes your job.

**"`ant beta:sessions connect` is just a log viewer."** Given the ID of an existing session, it loads the transcript and tracks it live, and it also lets you step in: you can message the agent, interrupt it, or allow or deny a tool call awaiting approval. It is limited to reading only when the session is archived or `terminated`.

**"Ctrl+C in the terminal view kills the session."** It detaches your terminal and nothing more. Ctrl+D on an empty input line has the same effect. The session continues, and connecting again brings back the whole history.

**"The terminal shows everything in a multiagent session."** A multiagent session has a coordinator and subagents, and the terminal view covers just the primary thread, including coordinator-subagent messages. To follow all threads, add `--web`, which opens the Console's session viewer in a browser:

```sh
ant beta:sessions connect sesn_011CZkZAtmR3yMPDzynEDxu7 --web
```

**"The `--web` URL can be bookmarked for later."** The printed address is good for one use, and that use must come within two minutes. The tab that opened it may be reloaded. Opening the viewer anywhere else takes a fresh run of the command.